The Zoom Meeting SDK for Web uses WebRTC for real-time communication, according to the Meeting SDK web reference in the Zoom plugin for Claude. Its optimizations target HD video at 720p and 1080p, low-latency audio, and adaptive bitrate. For codec support, the SDK uses H.264 for video, keeps VP8 as a fallback, and uses Opus for audio.